Hiroshi has inherited an old game engine whose authors never agreed on naming. Some source files end in .cpp, others in .cc or .cxx, and the headers are a mix of .h, .hpp and .hxx, with a few plain .c files for low-level routines. Before adding C and C++ tooling to Claude Code, he needs to know whether it will cover this whole mixture.

The Clangd LSP plugin, which brings the clangd language server into Claude Code, supports all common C and C++ file extensions. The ones named in its listing are .c, .h, .cpp, .cc, .cxx, .hpp and .hxx. Every extension in Hiroshi's engine appears on that list, so he does not have to rename files to fit the plugin. He does need clangd installed on his system.